**Q: After I set `web_tools.enabled: true` on my self-hosted Claude Managed Agents server, can every agent read any site? Our agents had their own restrictions on the hosted service.**

Per-agent restrictions still count. With web tools turned on, what an agent can read is determined by that agent's own web search and web fetch restrictions, the same way it works on the hosted Claude Managed Agents service. The server setting makes `web_search` and `web_fetch` available, and each agent's restrictions govern from there. If you also want limits that cover every agent on the server, add `web_tools.allowed_domains`, `web_tools.blocked_domains` or `web_tools.max_content_tokens` and apply the change. The two domain settings can't be used together.